"Review open PRs labeled `needs-review`, leave inline comments on any issues, and post a summary in the `#eng-reviews` Slack channel." This prompt leaves little to be asked: it identifies the work, describes a finished result, and gives the output a destination. That level of detail is what a prompt for a Claude Code scheduled task calls for. Such tasks work on their own and can't come back with clarifying questions, so the success criteria and the handling of results have to be written in up front.